A waste-management firm's developer writes this rule for labeling add-in conversations: anything beginning with "office" gets a Microsoft icon. Google Sheets conversations receive the wrong icon on the first day.

In the Claude Enterprise Compliance API, the `product_surface` field of a local session names the originating product, and both suites share the `office_agents` prefix. The suffix decides:

* Claude for Microsoft 365: `office_agents/excel`, `office_agents/powerpoint`, `office_agents/word`, `office_agents/outlook`
* Claude add-ins for Google: `office_agents/google_docs`, `office_agents/google_sheets`, `office_agents/google_slides`

A third case is `office_agents` with no suffix. It means the session came from Claude for Microsoft 365 or one of the Google add-ins and the app was not recorded. Nothing else in the response identifies the product, so it must not be assumed to be Microsoft 365. A generic icon fits that case.